**Once an MCP SDK earns its tier, it keeps it for good, doesn't it?**

It doesn't. SEP-1730, the Model Context Protocol (MCP) proposal created on 2025-10-29, includes a tier relegation process under which an SDK can lose its tier. Two triggers come from automatic validation. A Tier 1 ("fully supported") SDK is affected when compliance tests continuously fail for four weeks. A Tier 2 ("commitment to be fully supported") SDK is affected when 20% of compliance tests continuously fail for four weeks. The remaining trigger concerns maintenance: issues that are not addressed within two months. Both test-based triggers depend on failures that persist for the whole four weeks.